**Q: Claude Code ran npm in my pnpm project again. How do I make the rule stick?**

Add it to CLAUDE.md. That is the persistent context Claude Code loads in every conversation, so Claude sees the rule each session. It is suited to project conventions and "always do X" rules. For your project, the entry could read:

```
Use pnpm, not npm. Run tests before committing.
```

The signal for adding something to CLAUDE.md is Claude getting a convention or command wrong twice. Since this is the second time npm has appeared where pnpm belongs, you have reached that trigger, and the same test applies to other conventions in the project.